# Worked Example: Bundling a Custom Database Server

Suppose a Claude Code plugin ships its own database server and needs to expose it through Model Context Protocol (MCP), the mechanism that turns an external service's capabilities into tools. The `mcp-integration` skill in Anthropic's plugin-dev plugin (anthropics/claude-plugins-official) advises focusing on stdio for custom or local servers and on SSE for hosted services with OAuth. A server bundled with the plugin is the first case.

The skill's quick reference describes stdio as using a process for transport, suiting local tools and custom servers, and authenticating through environment variables. Its sample `.mcp.json`, placed at the plugin root, shows those traits:

```json
{
  "database-tools": {
    "command": "${CLAUDE_PLUGIN_ROOT}/servers/db-server",
    "args": ["--config", "${CLAUDE_PLUGIN_ROOT}/config.json"],
    "env": {
      "DB_URL": "${DB_URL}"
    }
  }
}
```

Both the executable and its config file are located through `${CLAUDE_PLUGIN_ROOT}`. The skill recommends that variable for portable paths and for all file references, and it warns against hardcoding absolute paths.

The skill's six-point configuration checklist applies as follows:

1. **Server type (stdio/SSE/HTTP/ws):** this is a stdio server; like the skill's other stdio samples, it has no `type` field.
2. **Type-specific fields, `command` or `url`:** `command` is present.
3. **Authentication configured:** stdio relies on environment variables, and the `env` block passes `DB_URL`.
4. **Environment variables documented:** `DB_URL` needs an entry in the README.
5. **HTTPS/WSS rather than HTTP/WS:** this entry has no `url` field to check.
6. **`${CLAUDE_PLUGIN_ROOT}` used for paths:** both paths comply.